Commands named `scroll`, `wait`, `triple_click`, `hold_key`, `left_mouse_down` and `left_mouse_up` were among the new options that computer use on the Claude API gained on February 24, 2025. Using them meant sending the `computer-use-2025-01-24` beta header, which the updated tool required. The tool version that introduced these commands was `computer_20250124`.